$450 is the ceiling on paint and materials in the desk_agent eval's made-up Acme Insurance manual, lifted only when an itemized invoice for them is on file. Before that ceiling, the payment is the billed amount or $40 per payable refinish hour, whichever is smaller. Payable refinish hours cannot exceed 1.5 per surviving refinish panel plus one blending hour, and that 1.0 hour stands even with zero surviving panels. No depreciation touches refinish labor or paint and materials. The refinish rules appear in step 9.4, adjusted repair cost, in Anthropic's claude-cookbooks repository.